**Putting an Expo website online**

A two-person agency built a museum guide with Expo, and the client now wants the web version live. The agency also wants a separate link for each pull request, so that the curator can review changes before they reach visitors.

The relevant skill is eas-hosting, part of the Expo plugin in the Claude marketplace on claude.com. The listing says that it deploys Expo websites and Expo Router API routes to EAS Hosting, and it labels the skill "EAS service (paid)". The work it describes includes exporting the web bundle, managing environment secrets, and running this command for production and PR (pull request) preview URLs:

```
eas deploy
```

That scope fits both needs: the production URL serves the museum's visitors, and the preview URLs give the curator something to open for each proposed change. The agency should budget for EAS Hosting as a paid service.